**`SandboxManager.getWindowsProfileRead()` in Anthropic Sandbox Runtime (srt)**

On Windows (alpha), this method reports whether srt's profile grant is in place. The profile grant is the on-disk permission that lets sandboxed commands read tool directories in the user's profile. The method returns `'granted'` when a current grant is recorded. It returns `'absent'` when none is recorded, because the grant was skipped at install or removed with `profile forget`. In the `'absent'` case a session runs exactly as it would without the feature. `initialize()` does not create the grant: its existence is the only switch.

```typescript
SandboxManager.getWindowsProfileRead() // 'granted' or 'absent'
```